**Getting guidance on building an MCP server for Claude**

A developer who wants to design a Model Context Protocol (MCP) server that works with Claude faces several decisions: whether to deploy it over remote HTTP, as an MCPB bundle or locally, how to shape its tools, how to handle auth, and whether to make it an interactive MCP app. The Claude plugin marketplace lists a plugin whose skills guide these decisions. It is called MCP Server Dev, or `mcp-server-dev`.